**My MCP server sends a sign-in link that's only about 5,000 characters, and Claude Code lets the user do nothing but decline. Isn't the limit 8,000?**

About 8,000 characters is the limit only for a URL with nothing to escape. In URL-mode elicitation, where a server asks the user to open a link, Claude Code hands the URL to the system's URL handler as a command-line argument and caps that argument's length after escaping. A character that needs escaping, such as `%` or `&`, counts four times: itself plus three escape characters.

A URL made largely of percent-escapes, with `%` as every third character, therefore hits the cap at roughly 4,000 characters. Once the escaped URL is over the cap, declining is the user's only choice.